**Q: model-update skill, anthropics/financial-services. Steps?**

There are six, in this order:

1. Identify What Changed
2. Plug New Data
3. Revise Forward Estimates
4. Valuation Impact
5. Summary & Action
6. Output

The model-update skill, part of the earnings-reviewer plugin in Anthropic's repository, begins by determining what prompted the update to the financial model and then enters the new figures. Forward estimates are revised next, and valuation is recalculated from those revised estimates. The fifth step covers the written summary along with the rating and price target, and the sixth lists the deliverables.